After losing a phone or SIM card that received Claude sign-in codes, stay logged in wherever a session is still open, since those browsers and apps should keep working for now. If the number is still yours, ask the mobile carrier, which can usually transfer it to a new SIM card. Support can't sign you in without a code or disable the requirement. With two-step verification by text message on, a code is the only way past the "Confirm it's you" screen.